**`Workspaces.Add` and `Workspaces.Remove` for telemetry destinations**

`client.Organization.TelemetryDestinations.Workspaces.Add` and `client.Organization.TelemetryDestinations.Workspaces.Remove` in Anthropic's Go SDK both target /v1/organizations/telemetry_destinations/{destination_id}/workspaces/{workspace_id}. `Add` sends POST and returns `*anthropic.TelemetryDestinationWorkspace`. `Remove` sends DELETE and returns `*anthropic.DeletedTelemetryDestinationWorkspace`. In both methods the string after the context is the workspace ID. That differs from `Workspaces.List` on the same service, where the string is the destination ID.

```go
// addBody:    anthropic.OrganizationTelemetryDestinationWorkspaceAddParams
// removeBody: anthropic.OrganizationTelemetryDestinationWorkspaceRemoveParams
added, err := client.Organization.TelemetryDestinations.Workspaces.Add(ctx, workspaceID, addBody)
removed, err := client.Organization.TelemetryDestinations.Workspaces.Remove(ctx, workspaceID, removeBody)
```